**Q: I'm new to the Zoom Video SDK on Linux. In what order do things happen in a bot's `main()`?**

The `main.cpp` in the Zoom plugin's Video SDK Linux session-join example (in the anthropics/knowledge-work-plugins repository) goes through seven steps:

1. Create the SDK object with `CreateZoomVideoSDKObj()`.
2. Call `initialize(init_params)` on it.
3. Register a delegate, the object that receives SDK event callbacks, with `addListener(delegate)`.
4. Fill in a `ZoomVideoSDKSessionContext` with the session details.
5. Call `joinSession(session_context)`.
6. Run the GLib main loop, which the SDK needs in order to dispatch events.
7. Clean up.

The listener is therefore attached before the join call, and the event loop starts only after the join call has returned a session.